**Q: Cross-channel quarterly summary with `/performance-report` in Anthropic's Marketing plugin: which metrics?**

That scope corresponds to the overall marketing report, the type that the performance-report skill in the knowledge-work-plugins repository uses for weekly, monthly or quarterly cross-channel summaries. The skill lists five items for it: total leads generated, marketing qualified leads (MQLs), pipeline contribution, customer acquisition cost (CAC), and a channel-by-channel summary. Channel-specific measures such as email open rate or keyword ranking movement belong instead to the skill's lists for the individual channel reports on email, social, paid and SEO/organic.